**Q: To get total generated tokens in the Python Agent SDK, do I add `thinkingTokens` to `outputTokens`?**

Don't add them, because that double-counts. In `ModelUsage`, the per-model entry in `ResultMessage.model_usage`, `thinkingTokens` holds the thinking tokens the model generated, and those are already included in `outputTokens`.

The key requires Python Agent SDK 0.2.150 or later, whose bundled CLI records it. It stays absent until a turn runs on a Claude Code version that records it, and it isn't declared on the `ModelUsage` TypedDict. Read it with `.get()` instead of indexing:

```python
def tokens(message):  # message is a ResultMessage
    for model, stats in (message.model_usage or {}).items():
        print(model, stats["outputTokens"], stats.get("thinkingTokens"))
```